Is the priority a smaller bill or quicker output? When many Messages API requests can be answered asynchronously, submitting them in one batch brings the price down to half the standard rate, and Claude Platform calls this batch processing. When output speed matters more, supported models can deliver up to 2.5 times more output tokens per second in exchange for premium pricing, which is fast mode.